**Q: I tried handing a list of PDF jobs to `client.messages.create` in Python. Wrong method, I guess?**

Yes, batches have their own method in the Python SDK: `client.messages.batches.create`. Call it on an `anthropic.Anthropic()` client and give it a `requests` argument, a list with one dictionary per individual request. Here, `pdf_data` is a base64-encoded PDF string:

```python
import anthropic

client = anthropic.Anthropic()
message_batch = client.messages.batches.create(
    requests=[
        {
            "custom_id": "summary-job",
            "params": {
                "model": "claude-opus-5-6",
                "max_tokens": 1024,
                "messages": [
                    {
                        "role": "user",
                        "content": [
                            {
                                "type": "document",
                                "source": {
                                    "type": "base64",
                                    "media_type": "application/pdf",
                                    "data": pdf_data,
                                },
                            },
                            {"type": "text", "text": "Summarize the tables in this document."},
                        ],
                    }
                ],
            },
        },
    ]
)
```

Append another dictionary for each additional job. This method uses the Message Batches API, which processes asynchronously, so Claude's answers are retrieved after processing ends.